**Checklist before a team workshop on self-hosted Claude Managed Agents**

Work through these items before several people share one Docker Compose stack of self-hosted Claude Managed Agents. The stack is for development, and agent tools run in containers on the host, so pick a machine that holds nothing you need to protect.

- [ ] **The release archive contains a `compose` directory.** Without it, you hold an earlier release, and the Docker Compose quickstart commands don't match it. Request the current release from your Anthropic account team. A deployment that is already running moves to the current release through the self-hosted upgrade procedure.

- [ ] **`docker compose up` gets past its variable check.** It can stop with `required variable CMA_PG_USER is missing a value`. For a new install, add this line to `.env` and run `docker compose up --build -d` again:

  ```text
  CMA_PG_USER=cma_server
  ```

  Leave the line out if you are upgrading a stack. An upgrade has its own fix for a missing `CMA_PG_USER`.

- [ ] **The `migrate` container exited with status `0`.** This one-time container creates the database tables, and the server doesn't start until it succeeds. If the server never comes up, run `docker compose logs migrate`.

- [ ] **The exercises fit within 10 session containers.** The stack starts 10 workers, and each runs one session's container at a time. A session takes a free worker at the moment it is created, so preparing sessions ahead of the workshop uses up capacity. One that never gets a message keeps its worker for up to an hour, and once all 10 are taken, the tool calls of any other session wait.